Intake, deadlines, a comms log and handoff memos are stored case by case, while clinic-wide details such as practice areas, supervision model and house templates go into a single clinic profile. Alongside both sits a review queue for the supervisor. These per-case files, the profile and the queue are what the legal-clinic plugin maintains for a law school clinic. The plugin is part of Anthropic's claude-for-legal repository on GitHub.